A reporting developer at a retailer pulls March figures on Claude add-ons and finds March 31 missing. She had set the end of her window to the last day of the month.

On `GET /v1/organizations/analytics/plugins`, the Claude API's beta Get Plugin Usage endpoint, `ending_date` is exclusive, so the window should end on April 1:

```
GET /v1/organizations/analytics/plugins?starting_date=2026-03-01&ending_date=2026-04-01
```

The parameter is a UTC date in YYYY-MM-DD format and is valid only together with `starting_date`. It can be at most today and at most 366 days after `starting_date`. If she leaves it out, it defaults to today. That default is resolved once, when the first page is served, and reused for the rest of the pagination sequence, so a long pull that crosses midnight keeps the same end date.